**Self-test with answer key: the Anthropic PHP SDK**

**Questions**

1. Write the call that asks Claude Opus 5.6 for the capital of France.
2. A colleague prints the result with `echo $message->content[0]->text;`. When does that line fail?
3. An app on Amazon Bedrock calls a model older than Claude 4.7. Which SDK versions suit it, and why?
4. True or false: PHP developers get the Agent SDK, a tool runner and structured output helpers.

**Answers**

1. The method is `$client->messages->create()`, and it takes named arguments. `messages:` is an array whose items are associative arrays.

```php
$message = $client->messages->create(
    model: 'claude-opus-5-6',
    maxTokens: 16000,
    messages: [
        ['role' => 'user', 'content' => 'What is the capital of France?'],
    ],
);
```

2. It throws whenever block zero is something other than a `TextBlock`. A typical case is extended thinking, where a `ThinkingBlock` holding Claude's reasoning leads the array. The safe form checks the type first:

```php
foreach ($message->content as $block) {
    if ($block->type === 'text') {
        echo $block->text;
    }
}
```

3. The 0.x line suits it, pinned with `composer require "anthropic-ai/sdk:^0.61"`. Releases from 1.0.0 upward send API version `2026-10-21`, which Bedrock accepts only when the model is Claude 4.7 or later.

4. False, since only two of the three exist. The Agent SDK is not available in PHP. The tool runner exists as a beta at `$client->beta->messages->toolRunner()`, and `StructuredOutputModel` classes help with structured output. Full marks require the exception too: through at least 1.22.0, neither helper works with the Bedrock `MantleClient` or with `Foundry\Client` for Microsoft Foundry.